Carmen is a product manager for a recipe app whose AI helper now has two versions of its prompt. She wants a small share of people to get the new one first, and she wants a particular group of testers to get it as well.

The configs-targeting skill in the LaunchDarkly plugin for Claude configures config targeting rules, which control which variations serve to different users. A variation is one version of a config, such as a given model and prompt. The skill enables four kinds of targeting: percentage rollouts, attribute-based rules, segment targeting, and guarded rollouts. A percentage rollout matches Carmen's small share of people, and segment targeting or an attribute-based rule matches her testers. After installing the plugin and signing in to LaunchDarkly, she or her engineer describes the rules to Claude or calls the skill:

```
/launchdarkly:configs-targeting
```